Three questions come up about any API key under review: when does it expire, whom does it act as, and where does it work? The Claude Admin API answers all three on every key that it returns. The acting identity is in `principal`, and the reach of the key is in `scope`. The expiry is in `expires_at`, so a reviewer looking for keys that were given no expiration picks out the records where `expires_at` is `null`.